Amara, a graduate student, wants Claude to read through her research files and produce a structured literature summary on its own. In the message box she sees two options, picks the one meant for longer tasks, and is met with a prompt to upgrade. She wonders whether something is broken. Nothing is: the option she chose is Claude Cowork, where Claude takes a described outcome and works through steps such as reading files and creating documents. When selecting **Cowork** brings up a request to upgrade, it means her current plan doesn't include Cowork. This differs from cases where the **Chat** and **Cowork** options are hidden entirely, which have other causes, such as incognito being on.